Two months ago, Ana built an agent for her property-management startup with a guided tool, then got pulled into fundraising. Now she cannot remember exactly what she set up or what to improve next.

She built it with launch-your-agent, the Claude Code skill for Claude Managed Agents, and the same repository, anthropics/launch-your-agent, has a companion skill for her question. It lives in `.claude/skills/wrap-up/` and serves as an explicit close-out or status check for a built agent. It can be used when the build is done or any time later, so the two-month gap is fine. Running Claude Code inside the repository folder, she types:

```
/wrap-up
```

The skill refreshes the overview page, recaps every primitive (Managed Agents building block) she now owns, and suggests the next 1–2 upgrades.